**Pausing activity recording during a reorganization**

An IT administrator at a logistics company has been told to stop feeding Claude activity into the company's internal reporting tool. She searches for a separate "disable" page or an off-switch endpoint and wonders whether she missed a step.

The Compliance API, which exposes an organization's Activity Feed and related data, is switched off with the same **Compliance API** toggle that enabled it during setup. She goes back to that toggle and turns it off.

Two conditions matter before she does. Activity and transcripts that aren't captured while the Compliance API is off can't be recovered later. And a Claude Console organization with Enterprise Frontier Safeguards can't turn the Compliance API off itself, because Safety Cases and Access Transparency need it. If the toggle won't turn off for her, she can ask the Anthropic account team or Anthropic support.